# Worked example: a bug-fixing agent with the Python Claude Agent SDK

This example uses the Claude Agent SDK for Python to repair a small file. Save the following as `utils.py`:

```python
def calculate_average(numbers):
    total = 0
    for num in numbers:
        total += num
    return total / len(numbers)


def get_user_name(user):
    return user["name"].upper()
```

Two inputs crash it. `calculate_average([])` divides by zero, and `get_user_name(None)` raises a TypeError.

Next, create `agent.py` in the same directory:

```python
import asyncio
from claude_agent_sdk import query, ClaudeAgentOptions, AssistantMessage, ResultMessage


async def main():
    async for message in query(
        prompt="Review utils.py for bugs that would cause crashes. Fix any issues you find.",
        options=ClaudeAgentOptions(
            allowed_tools=["Read", "Glob"],
            permission_mode="acceptEdits",
        ),
    ):
        if isinstance(message, AssistantMessage):
            for block in message.content:
                if hasattr(block, "text"):
                    print(block.text)
                elif hasattr(block, "name"):
                    print(f"Tool: {block.name}")
        elif isinstance(message, ResultMessage):
            print(f"Done: {message.subtype}")


asyncio.run(main())
```

Two settings in `ClaudeAgentOptions` grant approval up front. `allowed_tools` pre-approves the `Read` and `Glob` tools, and `permission_mode="acceptEdits"` approves file edits automatically.

The body of the loop picks out the human-readable parts of the stream. For an `AssistantMessage`, it walks through `message.content`. A block with a `text` attribute holds Claude's reasoning, and a block with a `name` attribute identifies the tool being called. A `ResultMessage` carries the final result, whose `subtype` is printed.

Start the agent with `uv run agent.py` in a uv project. If you installed the SDK with pip, keep the virtual environment activated and use `python agent.py`.

Working on its own, the agent reads `utils.py`, finds the edge cases that would crash, and edits the file to add error handling. The terminal shows its reasoning and each tool call, and the last line is `Done: success`. Open `utils.py` afterward and you will find defensive code for empty lists and null users.